A name that imitates a reserved marketplace name is enough to get a marketplace blocked in Anthropic's coding tool. The rule covers new additions, which are refused, and it also reaches back to earlier additions, which no longer load. This treatment of look-alike plugin marketplace names arrived with Claude Code release 2.1.280.